A freelance illustrator pastes a demand letter into Claude, reads the options it lays out, and is tempted to reply that evening.

The cease-desist skill in Anthropic's claude-for-legal ip-legal plugin tells Claude to close the in-chat triage presentation with this guardrail, verbatim:

> This is a triage memo, not advice. The strength assessment above is a first read based on the letter alone — it does not account for facts you haven't told me, registrations I can't verify, or jurisdictional issues. An attorney evaluates before you respond, decide to ignore, or commit to a path.

Because the illustrator is a non-lawyer, the skill also has Claude add the "find-an-attorney" routing paragraph from send mode, the mode used for drafting outgoing cease-and-desist letters.